A figure such as 640 units tells a small business owner little about the decision in front of them, which is how much money to spend. So when Claude proposes purchase orders, the dollar amount is supposed to appear first and the request for permission to draft them second. "The dollar total goes before the question" is how the inventory-planner skill in Anthropic's Small Business plugin words this instruction, in its reference file `po_drafting.md`.